**When files in a session's private folder are deleted**

Who deletes the session decides how long its private folder survives in Claude Desktop. Deletion by `codeSessionRetentionDays` usually removes the folder and files immediately. Deletion by a person usually removes them a week or more afterward, and a shorter retention period doesn't speed that up. Before a person deletes such a session, a warning names the files at stake. The private folder is one the app creates for Code sessions with no folder, a third-party (3P) deployment feature that arrived, like the warning, in v7.37095.0 on 2026-11-24.